**Q: Claude Code only uses one model, so enabling a single Claude model in Model Garden should be enough, shouldn't it?**

Enable two. When Claude Code runs on Google Cloud's Agent Platform (the Google managed Claude service) and no model has been pinned, it uses `claude-opus-5-5` as its primary model and handles background tasks with its default Claude Sonnet model. Claude Code's list of default models gives the IDs of both. In Model Garden, the Google Cloud console area where each model has a card, open both cards and click Enable on each one.